**How a Claude model tier gets dropped from a cost search unnoticed**

A Claude model tier can look too expensive at low effort simply because its cost was projected from tokens recorded at another effort level. The projection then runs high by about the effort ratio between the two settings. When the inflated figure feeds the cost-plausibility screen, the check that admits tiers to the model × effort grid, the error pushes toward silent exclusion. The safeguard is the effort-matching requirement: project low-effort cells from a low-effort token profile.